**I've been reading about Ask Aya, the Claude-based tool from the National Domestic Workers Alliance. My impression is that its president thinks an app can help one worker, but that people acting together can do more. Have I got that right?**

Yes, that is close to how Ai-jen Poo, co-founder and president of the National Domestic Workers Alliance, put it in Anthropic's case study on the organization. Speaking about Ask Aya, the alliance's AI support tool for domestic workers, she said, "There is a level of empowerment that can be achieved individually and supported by technology." She then added, "But there is a different level of impact that can be achieved in community." Her word for the community's impact is "different," and she credits technology with supporting individual empowerment.